A university's IT ticketing system already emails staff when their ticket for more Claude Enterprise spending is resolved. The developer wiring in the decision step wants that email to be the message people rely on.

The approve and deny calls for increase requests in the Spend Limits API accept `suppress_notification`. Pass `suppress_notification: true` when your own system notifies the requester. In the Python SDK, under the `client.beta` namespace, a denial looks like this:

```python
client = anthropic.Anthropic()

increase_request = client.beta.organization.spend_limits.increase_requests.deny(
    "slir_01AbCdEfGhIjKlMnOpQrSt", suppress_notification=True
)
```

An approval takes the same flag together with the new cap:

```python
increase_request = client.beta.organization.spend_limits.increase_requests.approve(
    "slir_01AbCdEfGhIjKlMnOpQrSt", amount="75000", suppress_notification=True
)
```

The ticketing system then sends its own message. Either call needs an Enterprise Admin API key with `write:spend_limits` in a Claude Enterprise organization.